# Questions and answers: limits and controls of the Claude Security plugin

These answers cover the Claude Security plugin for Claude Code, which scans a repository for vulnerabilities and can suggest patches.

**Will a scan follow instructions written in the repository?**
Text addressed to the scan is noted, not obeyed. The plugin reads code, comments and any `CLAUDE.md` in the tree as data under review, treating what the repository says as evidence.

**Does that make it safe against malicious code?**
No. The plugin's README says the rule keeps the work anchored to the evidence under the trusted-code model, and that "it is not a defense against a hostile repository."

**Will a second scan of the same code match the first?**
It may not, because scans are nondeterministic and can surface different findings. The README adds that regular scanning builds coverage and that the same scan finds more over time as models improve.

**Does the "Suggest patches" job change the repository's history?**
It applies nothing, commits nothing and pushes nothing. A user who wants a patch applied, or made into a pull request, asks Claude, which carries it out as a separate request the user can watch.

**What usage data is sent?**
The plugin uses Claude Code's built-in telemetry to report its Python minor version and these counts: scans started and finished, findings by severity, patches drafted, the step that failed when one does, and how often a scan is suggested after a push.

**How is that turned off?**
Set `DISABLE_TELEMETRY=1`, `DO_NOT_TRACK=1` or `CLAUDE_CODE_DISABLE_NONESSENTIAL_TRAFFIC=1`, and the counts are not sent to Anthropic.

**Can the suggestion to scan after a push be stopped?**
Yes. It has its own setting:

```
CLAUDE_SECURITY_SCAN_TIP=off
```